**Onboarding questions: calling Claude Sonnet 5.5 from several clouds**

*We call Claude Sonnet 5.5 through more than one provider. Can one model string serve them all?*

It serves five of the seven platforms. The plain ID `claude-sonnet-5-5` works on the Claude API, Microsoft Foundry, Claude Platform on AWS, and both kinds of Claude Models on Google Cloud, the Google managed one and the Anthropic managed one. The two Amazon Bedrock entries add prefixes: `anthropic.claude-sonnet-5-5` on Amazon Bedrock, and `global.anthropic.claude-sonnet-5-5` on Amazon Bedrock (bedrock-runtime).

*Claude Platform on AWS runs on AWS. Does it take a Bedrock-style prefix?*

No. Claude Platform on AWS uses the unprefixed `claude-sonnet-5-5`.

*Our shared client wrapper fills in a default `temperature` for every model. Is that safe?*

It breaks requests to Claude Sonnet 5.5. The model answers with a 400 error when `temperature`, `top_p`, or `top_k` is set, so the wrapper has to leave all three out.

*Should we hard-code the model's limits in the wrapper?*

You can look them up instead. The Models API reports the limits and capabilities of Claude Sonnet 5.5 programmatically.

*How long can we plan around this model?*

Claude Sonnet 5.5 came out on September 28, 2026 and now carries the status Active (legacy). It remains available, and its retirement will come no sooner than September 28, 2027. That date is an earliest bound and does not announce a shutdown day. The current Sonnet model is Claude Sonnet 5.6, and teams on Claude Sonnet 5.5 should consider migrating to it.